An engineering manager at a company with several organizations under one parent wants a single inventory of the Artifacts those organizations own. He asks a developer whether Anthropic's Compliance API has a listing that covers them.

It does. The endpoint is called List Code Artifacts:

```
GET /v1/compliance/apps/code/artifacts
```

It lists Artifacts owned by organizations under the parent organization, which is the scope the manager asked about. The developer notes the `code` segment in the path, because a similar-looking route exists without it: `GET /v1/compliance/apps/artifacts/{artifact_version_id}` returns metadata for a single artifact version and is not this listing. To go from the inventory to the content of a particular version of a Code Artifact, the developer uses `GET /v1/compliance/apps/code/artifacts/{artifact_id}/versions/{version_id}`, which streams that version's content.